Rosalind runs support for an online furniture shop. When a shopper gets stuck at checkout, she wants a support worker to look at the same web page as the shopper, and she asks her developer how the system tells the two people apart.

With Zoom Cobrowse, the distinction is a number called `role_type`. The cobrowse-sdk skill in the partner-built Zoom plugin, found in Anthropic's knowledge-work-plugins repository, says Cobrowse uses two roles:

- `role_type=1` is the customer session.
- `role_type=2` is the agent session.

In Rosalind's shop, the stuck shopper takes the customer role with value 1, and the support worker takes the agent role with value 2. The skill calls this arrangement the "Two Roles Pattern" and advises a separate JWT for each of the two roles.